An allowed page in Claude Desktop's built-in browser may pull scripts and images from other sites and send data to them. The way to narrow this is to put the permitted hosts and the allowed sites in `allowedEgressHosts`, accepting that commands Claude runs can reach the same hosts. The behavior dates from v20.3155.1 (2026-12-24) and concerns third-party (3P) deployments in which `builtinBrowserDefaultDomainPolicy` has the value `block`.